**Decision guide: where to look in the Claude Managed Agents Sessions API**

Questions about a Claude Managed Agents session lead to different objects and endpoints in the beta Sessions API.

**How many tokens has the session used?** Read `BetaManagedAgentsSessionUsage`, which accumulates over all turns. `input_tokens` and `output_tokens` give the totals consumed and generated. For the prompt cache, `cache_read_input_tokens` covers reads, and `cache_creation` covers the tokens spent creating entries, divided by cache TTL (lifetime). The object also has `active_seconds`, `list_cost` and `server_tool_use`. All seven fields are optional.

**What are the session's timing statistics?** Those belong to a different object, `BetaManagedAgentsSessionStats`.

**Which agents can a workflow run use?** When the agent can start workflow runs, the setting is a `BetaManagedAgentsSessionMultiagentWorkflowsEnabled` object. Check `predefined_agents` for the full definitions of the saved agents that are open to a run's plan. Check `inline_agents` to learn whether the plan can define inline agents, which are not saved.

**How are the session's resources viewed or changed?** The choice depends on whether the task concerns the collection or a single resource.

| Task | Request |
|---|---|
| Add a resource | `POST /v1/sessions/{session_id}/resources` |
| See all resources | `GET /v1/sessions/{session_id}/resources` |
| Read one | `GET /v1/sessions/{session_id}/resources/{resource_id}` |
| Change one | `POST /v1/sessions/{session_id}/resources/{resource_id}` |
| Remove one | `DELETE /v1/sessions/{session_id}/resources/{resource_id}` |

Adding and changing share the `POST` method. The request without a `resource_id` adds a resource, and the request with one updates that resource.